**`limited` networking in Claude Managed Agents environments**

`limited` is a networking type for a Claude Managed Agents environment, set in the environment's `config.networking`. Its shape is:

```json
{"type":"limited","allowed_hosts":["api.example.com","*.example.com"],"allow_mcp_servers":true,"allow_package_managers":true}
```

Entries in `allowed_hosts` are hostnames only, written without a scheme. The two booleans, `allow_mcp_servers` and `allow_package_managers`, default to false. One combination is rejected: when the environment also sets `packages`, `limited` networking must include `"allow_package_managers":true`, or the create call returns a 400.